**Q: So each bear, base and bull block in the dcf-model skill needs its own row of years under the title, even though that repeats three times?**

Yes. Anthropic's dcf-model skill (anthropics/financial-services repository) puts assumptions in separate Bear Case, Base Case and Bull Case blocks. Each has a section header merged across cells and contains the full set of discounted cash flow (DCF) assumptions across the projection years. A column header row of years (FY2025E, FY2026E, etc.) must sit immediately below the title, because without it users cannot tell which value corresponds to which year. The skill's example bear block looks like this:

```csv
BEAR CASE ASSUMPTIONS (section header, merge cells across)
Assumption,FY1,FY2,FY3,FY4,FY5
Revenue Growth (%),12%,10%,9%,8%,7%
EBIT Margin (%),45%,44%,43%,42%,41%
```